**In what order do I attach storage and disable Human Review?**

*My provisioning script for Enterprise Frontier Safeguards runs one small step at a time: attach the customer's bucket to the workspace, then turn off Anthropic Human Review. It never gets past step one. I thought storage had to be in place first?*

Those two steps belong in a single call. Anthropic refuses to attach a bucket or a key to a workspace while Anthropic Human Review is still on, which is exactly the state your first step runs in.

For a platform offering Enterprise Frontier Safeguards (EFS) to its customers, the fix is to use the Admin API and send one request that sets both storage fields, so that the bucket is attached and Human Review is turned off together. Merge the two steps of your script into that request.